`/journal-entry` and `/reconciliation` are two slash commands in Anthropic's Finance & Accounting plugin. The first handles journal entry preparation: it generates accruals, fixed asset entries, prepaids, payroll and revenue entries, with proper debits/credits and supporting detail. The second handles account reconciliation: it compares general ledger (GL) balances to subledger, bank or third-party balances and identifies the reconciling items.